The step 4 check-in in Anthropic's single-agent-loop-kit skill, held after a subagent handoff has been replaced by a tool and measured, puts a single question to the person under its Need part:

```
Keep it and go on to <next item>? keep and go on / keep and stop / fix / revert
```

The person decides. The item is then ticked in `PLAN.md`, with the numbers and the person's decision recorded alongside it.